# Recipe: stricter review for release branches with Claude Approvals

**Goal.** Pull requests that target a release branch, or that land in a public repository, should take two people. All others should take one.

**Ingredients.** Two facts supply the test in `.claude/approvals.yml`. `pr/base` holds the branch that the pull request targets, and its branch pattern goes in single quotes: `"pr/base = 'release/**'"`. `settings/repo_visibility` holds the repository's visibility, which is `public`, `internal`, or `private`: `"settings/repo_visibility = public"`.

```yaml
version: 1
mode: observe
rules:
  - purpose: "Release branches and public repositories take two people."
    paths: ["src/**"]
    if: "pr/base = 'release/**' OR settings/repo_visibility = public"
    verdict: { claude: comments, seats: 2 }
  - purpose: "Every change takes one person."
    paths: ["src/**"]
    verdict: { claude: comments, seats: 1 }
```

**Why there are two rules.** `if` makes the first rule apply only while its condition is true. Whenever a rule has an `if` key, add another for the same files with a `verdict` and no `if`, so that something still applies when the condition is false. When both rules apply, Approvals takes the strictest verdict. The same pairing works for size: swap in `if: "pr/files_changed > 50"`, and pull requests above 50 files take two people while smaller ones take one.

**Trying it out.** The top-level `mode: observe` line applies to both rules and shows what they would decide. Neither rule applies to or covers a file until it's enforced. Delete the line to fall back to the default, `enforce`, and merge the change into the default branch, which is where Approvals reads policy files.